A backend engineer named Tomás keeps his message queue and search service defined in a Compose file. He wants Claude to debug an integration test from his phone, away from the laptop where those containers normally run.

A Claude Code cloud session can handle this, because Docker is available there for running containerized services. Tomás asks Claude to bring up the project's services, and Claude runs:

```bash
docker compose up
```

Whether the images can be pulled depends on the network access level of the cloud environment, the configuration that each cloud session runs in. The default allowlist of domains includes Docker Hub and other common registries. Cloud sessions are offered on Pro, Max, Ultra, and Team plans, and to Enterprise users whose seat includes Claude Code.